**The Console deployment form and self-hosted targets**

The Console deployment form creates Claude Managed Agents (beta) deployments, but it doesn't offer memory stores when the target environment is `self_hosted`, the type in which tools run on your infrastructure. The gap is in the form. A deployment on a self-hosted environment may still carry `memory_store` resources, the only resource type such environments accept, and you attach them through the API or an SDK.